Renata sells handmade candles online and keeps her orders, stock and invoices in Bling. She already uses Claude for other work and wonders whether she can look at her store's records from the same place instead of switching back and forth.

The answer is Bling MCP, a plugin listed in the Claude marketplace. Its tagline reads "Access and manage your Bling directly in Claude." The listing describes it as the official Model Context Protocol (MCP) connector for Bling, and it calls Bling "Brazil's leading e-commerce platform." A connector in this sense links Renata's Bling account to Claude so that she can reach and manage it there.

To set it up, she opens the listing at claude.com/marketplace/plugins/bling-mcp and selects "Add to Claude." Authentication requires a direct OAuth login, according to the listing.